Event payloads can gain fields and enums can gain values, so the partner-built Zoom plugin for Claude (in anthropics/knowledge-work-plugins) advises keeping a Zoom Phone integration's webhook handlers and Smart Embed iframe handlers tolerant of both changes. Three more recommendations accompany that one: feature-flag any optional payload fields, hold endpoint constants in a central place organized by version target, and do the normalization of inbound payloads in a single adapter layer. The plugin's phone skill collects these four practices under the name version drift strategy.